**Another team administers Okta here, and I need to write them a ticket for Claude API Workload Identity Federation. How should I split up the work?**

Write it as two items. The first is an Okta service application: a new app integration in the Okta Admin Console of type **API Services** (OIDC, machine-to-machine). Ask the admins to send you the **Client ID** that Okta generates for it.

The second item is the authorization server. They can configure the default server or create a new custom one, and it needs an audience, a scope, an access policy and any custom claims that you want Anthropic's federation rule to match on. Describe the outcomes instead of exact clicks, because navigation depends on the Okta org configuration and admin console version.